# Reference card: charts for spread, relationships, places, flows and targets

The Data Analyst plugin (`data`) in Anthropic's GitHub repository anthropics/knowledge-work-plugins includes a skill called `data-visualization`. It gathers chart selection guidance, design principles, accessibility considerations and Python code patterns for matplotlib, seaborn and plotly. Its selection guide starts from the data relationship being shown, and part of it is restated here.

| Question the chart answers | First choice | Other options |
|---|---|---|
| How are values distributed? | Histogram | Box plot (comparing groups), violin plot, strip plot |
| Are two variables correlated? | Scatter plot | Bubble chart (third variable as size) |
| Are many variables correlated? | Heatmap of the correlation matrix | Pair plot |
| What is the geographic pattern? | Choropleth map | Bubble map, hex map |
| How does a flow or process run? | Sankey diagram | Funnel chart (sequential stages) |
| How are things linked in a network? | Network graph | Chord diagram |
| How does performance compare with target? | Bullet chart | Gauge (single KPI only) |
| How do multiple KPIs look at once? | Small multiples | Dashboard with separate charts |

**Terms.** A choropleth map shades regions by value. A Sankey diagram draws flows as bands between stages. A KPI is a key performance indicator, and small multiples are a grid of small charts displayed together.

**Conditions attached to alternatives.** Four options in the last column carry a qualifier. The box plot is for comparing groups, the bubble chart is for adding a third variable, the funnel chart is for stages that occur in sequence, and the gauge is restricted to one KPI.